**So the incident mode of `/brief` isn't just for data breaches? An IP dispute would count too?**

Correct. The incident brief mode, invoked as `/brief incident [topic]`, is part of the `/brief` skill in the legal plugin of Anthropic's anthropics/knowledge-work-plugins repository. It is a rapid briefing for developing situations that require immediate legal attention. The examples it names are data breaches, litigation threats, regulatory inquiries and IP (intellectual property) disputes, and that list is open-ended. As with the skill's daily and topic modes, an incident brief assists with legal workflows but is not legal advice, and qualified legal professionals should review it before it is relied upon.